**Limiting skills to one team in Claude**

Suppose an organization has 10 skills meant only for its marketing team. Provisioning them one by one in Organization settings > Plugins & skills would hand them to every member. On a Claude Enterprise plan, the way to narrow the audience is to add the 10 skills to a plugin and assign the plugin to the marketing group, which then becomes the only group that gets them.